While writing the dispatch logic for a hotel's guest-messaging assistant, a developer plans two branches, one for "list saved notes" and one for "open a note", and needs to know how the requests differ.

In the Claude API memory tool, available on all Claude 4 and later models, both use one command, `view`, and differ only in `path`. Claude checks its memory directory with a `tool_use` block like this:

```json
{
  "type": "tool_use",
  "id": "toolu_01C4D5E6F7G8H9I0J1K2L3M4",
  "name": "memory",
  "input": {"command": "view", "path": "/memories"}
}
```

To read a specific file, it sends the same command with a file path:

```json
{
  "type": "tool_use",
  "id": "toolu_01D5E6F7G8H9I0J1K2L3M4N5",
  "name": "memory",
  "input": {"command": "view", "path": "/memories/customer_service_guidelines.xml"}
}
```

The application's handler therefore looks at whether the path names a directory or a file, and returns a listing or the file's contents in a `tool_result` block. Paths outside `/memories` must be rejected.